`inferenceBedrockBaseUrl`, the Bedrock base URL key in Claude Desktop on 3P, is origin-pinned. When a bootstrap server (a server that returns configuration keys to the app) delivers this URL, it must share the origin of `bootstrapUrl`; otherwise Claude Desktop drops it. Setting `bootstrapOidc` lifts the limit. The limit also does not apply when the value comes from an MDM profile, the local configuration file or the Enterprise Admin Console.